**Selecting an Amazon Bedrock service tier from Claude Code**

The values `flex`, `priority`, and `default` are the Amazon Bedrock service tiers that Claude Code lets you choose between. A person running Claude Code on Amazon Bedrock makes the selection with the environment variable `ANTHROPIC_BEDROCK_SERVICE_TIER`. Placing it under the `env` key of a settings file such as `~/.claude/settings.json` applies the tier every time `claude` runs:

```json
{
  "env": {
    "ANTHROPIC_BEDROCK_SERVICE_TIER": "flex"
  }
}
```